Should the server be running before the test starts? Ayesha maintains two tool servers, one a local script and one reached over the network, and she needs the answer for each.

It depends on the transport, the way the test script talks to the server. The evaluation script in Anthropic's mcp-builder skill, `scripts/evaluation.py`, supports three transport types, selected with `-t`: stdio, sse (Server-Sent Events) and http (Streamable HTTP). With stdio, the script launches and manages the MCP server process automatically, and the server must not be run manually. With sse or http, the server must be started separately before the evaluation runs, and the script connects to the already-running server at the specified URL. Ayesha leaves her local script alone and lets the harness start it, but brings up the networked server herself first.